At a small company sponsoring a trial of a cardiac device, the regulatory affairs manager is drafting the protocol. She needs to state what her company owes, and by when, once a site reports unforeseen harm from the device.

Section 8.3.6 of the clinical protocol template in the clinical-trial-protocol skill (in Anthropic's anthropics/healthcare repository) offers example text for device protocols. It makes the study sponsor responsible for evaluating an unanticipated adverse device effect. The sponsor reports the results of that evaluation to the Food and Drug Administration (FDA), to all reviewing Institutional Review Boards (IRBs) and to participating investigators within 10 working days after first receiving notice of the effect. The duty continues after that first report: the sponsor then submits such additional reports concerning the effect as FDA requests. The template ties these terms to 21 CFR 812.150(b)(1), so she can adapt the example text for her protocol.